**Q: I keep seeing "create-viz" mentioned alongside Anthropic's data plugin. What is it actually for?**

A: It is a skill in the Data Analyst plugin, which lives in Anthropic's knowledge-work-plugins repository on GitHub. Its job is to create publication-quality data visualizations with Python. The skill's description names four situations where it applies: turning query results or a DataFrame (a pandas table of data) into a chart, selecting the right chart type for a trend or comparison, generating a plot for a report or presentation, and building an interactive chart with hover and zoom. The plugin is primarily designed for Cowork, Anthropic's agentic desktop application, though it also works in Claude Code.